**Lab notebook: probing project reports with the Go SDK**

These notes follow a series of trial requests to the usage endpoint of the Usage and Cost Analytics API, using the beta project and project tag parameters (`analytics-usage-cost-2026-08-24`).

**Trial 1.** I put `claude_project_id` in `GroupBy`, set `TimeBucketWidth` to `1h`, and omitted `EndingAt`. That breaks a rule: a request grouped by project or tag must give the end of the range whenever it sets a bucket width.

**Trial 2.** With `EndingAt` added, 3 days is the most that `1h` allows. Switching to `1m` lowers the ceiling to 6 hours. Each width accepts only 1 project tag in `GroupBy` and no other dimension such as `model`.

**Trial 3.** I cleared the width, then grouped by `claude_project_id`, `model` and five tags over 2 days. Seven entries looked like too many for the API's cap of five dimensions, but tags aren't counted, so only two are used. `EndingAt` is still required, this time because of `model`.

**Trial 4.** I tried to restrict trial 3 with `RBACGroupIDs` and got a `400` error. Project or tag grouping can't be paired with that filter, or with grouping by `rbac_group_id`.

**Trial 5.** I filtered through `Tags` instead, with 12 values of `cost_code` and 9 values of `region` nested under `ClaudeProject`. The limit is 20 tag values across the whole request, so 21 returned `400`. After I dropped one value, the filter selected usage that had any listed cost code and also any listed region. An empty string among a key's values asks for usage with no value for that tag.